Saving a file downloaded from the Claude API to a local path takes two steps in the Anthropic Java SDK. First, open the binary response in a try-with-resources block with `client.files().download(params)`, where `params` holds the download parameters. Second, copy the response body to the destination string `path`, which is done by `Files.copy` with the `REPLACE_EXISTING` option.

```java
import com.anthropic.core.http.HttpResponse;
import java.nio.file.Files;
import java.nio.file.Paths;
import java.nio.file.StandardCopyOption;

try (HttpResponse response = client.files().download(params)) {
    Files.copy(response.body(), Paths.get(path), StandardCopyOption.REPLACE_EXISTING);
}
```